Diego builds a checkout page with Claude Code and keeps falling into the same loop. He receives code, tries it, finds a wrong total or a misplaced button, and asks for a fix. Every round costs more tokens.

Two habits shorten that loop. The first is giving verification targets, meaning something Claude can check its work against. Diego can include test cases, paste screenshots, or define the expected output in his prompt, for instance the exact total that a sample cart should produce. When Claude can verify its own work, it catches issues before he needs to request fixes.

The second is testing incrementally: write one file, test it, then continue. Diego can have the pricing file written and tested before the page layout starts, which catches issues early.